Kenji, a platform engineer at a publishing house, restricted plugin installs with `strictKnownMarketplaces` and turned on `disableSideloadFlags`. Even so, a colleague's homemade helper, saved as files in her home directory, still loads in Claude Code each morning.

Neither of those keys covers skills and agents kept in a home directory or in a repo's `.claude/` folder. The Claude Code managed setting that does is `strictPluginOnlyCustomization`, placed in the admin-owned managed settings:

```json
{
  "strictPluginOnlyCustomization": ["skills", "agents"]
}
```

The block isn't total. Claude Code still loads its bundled skills and built-in agents. It also keeps loading skills and agents from the managed policy directory and from plugins, with one exception: those from skills-directory plugins don't load. For the colleague, the practical route is to ship her helper through a plugin in the approved marketplace.